**`tool_change` events and the `mid-conversation-tool-changes-2026-07-01` beta (PHP)**

`tool_change` events were added to the Anthropic PHP SDK in version 0.40.0 (2026-07-24), together with tool addition blocks and tool removal blocks. The beta named `mid-conversation-tool-changes-2026-07-01` came one release later, in version 0.41.0 on 2026-08-06. The date inside the beta's name, 2026-07-01, is therefore earlier than the date on which the PHP SDK added it.